Six colleagues piloted a conference-badge bio writer, and its developer has drafted an email asking them to reconnect after launch because their names have vanished from the app's settings. The email isn't needed.

What happened is approval. A Linked billing app in the Claude Platform OAuth beta carries the status **In review** from submission until Anthropic decides. Once it's approved, the app is live and the OAuth apps page in the Claude Console lists it as **Active**. The **Who can link** setting moves from **Test users only** to **Any Claude user**, so any eligible customer can link an organization. The Console hides the **Test users** list at that point, yet the connections those testers made stay in place.

An organization that Anthropic invoices for its API usage has a different path: its app skips the review.